`get_summary(results)` computes statistics for the fixed async Python client in the Claude Cookbook "Memory & context management with Claude Sonnet 4.6" (published May 22, 2025). Claude made it a `@staticmethod` that receives the list of `FetchResult` objects as a parameter, so it has no dependency on instance state. An empty list gives a `success_rate` of 0.

```python
@staticmethod
def get_summary(results: List[FetchResult]) -> Dict[str, Any]:
    successes = sum(1 for r in results if r.is_success)
    errors = len(results) - successes

    return {
        "total_responses": len(results),
        "successful": successes,
        "errors": errors,
        "success_rate": successes / len(results) if results else 0,
    }
```